**The `failed` result keeps an async loop going after a tool error**

A `failed` result tells Claude that a tool call has ended. In a loop for async tools on the Claude Messages API, where slow calls get a running result first and their outcome later, send it in two error cases: a quick tool fails, or a slow tool can't start. The error then becomes that call's answer and doesn't end the loop. The sample Python async tool loop already works this way. The programs in the tutorial "Build an async tool loop" don't do it for your own tools, so add the step yourself.